**Where is my Claude payment managed if I subscribed in the mobile app?**

*I bought Claude Max on my phone and my partner bought Pro on hers. I have an iPhone and she has an Android. Where are these subscriptions handled?*

Each one is handled on the phone where it was bought. A Pro, Max, or Ultra plan subscribed to through Claude for iOS has its subscription and payment handled directly on the iOS device. A plan subscribed to through Claude for Android has both handled directly on the Android device. That affects cancelling as well, since you cancel from the platform you signed up on: you would follow the iOS steps, and she would follow the Android steps, which finish in Google Play.